A test suite exercises only the requests someone thought to write, whereas the `openshell-policy` quickstart for Claude Managed Agents needs to cover every request a sandbox policy could allow. It gets that coverage from a solver that reasons over both the policy and the ceiling, which is the signed file of maximum network access. The quickstart's Python tool, `agentpolicy`, carries out the proofs, and the solver that decides them belongs to NVIDIA OpenShell and is named `openshell-prover`.